Before installing anything, a freelance translator likes to know where her documents go. She wonders whether asking Claude about a PDF sends the file off to some conversion website.

For PDF Tools, a plugin in the Claude marketplace, the answer has two parts. According to its listing, the plugin reads, renders, edits and saves files on the user's machine and does not upload them to a separate PDF service. However, text, images or metadata that it returns through MCP, the connection between the plugin and the app hosting it, may be processed under the selected host or model provider's data terms. The file operations are local, while content handed back for analysis may be processed under those terms.

She also controls the plugin's reach: Claude Desktop users choose which folders PDF Tools may read from or write to.